Claude on the web comes with a Claude Code deployment only when the organization uses Claude for Teams or Claude for Enterprise. Five other deployment options do not include it: the Anthropic Console, Amazon Bedrock, Claude Platform on AWS, Google Cloud's Agent Platform (formerly Vertex AI) and Microsoft Foundry.